**Anthropic-held client credentials**

Anthropic-held client credentials are one of the Anthropic-side features that depend on how an MCP server is distributed to Claude users. They are available to directory connectors, the servers listed in Anthropic's directory after review. They are not available to custom connectors, the servers that a user or an organization Owner adds to Claude by entering a URL.